**Which headers carry `2026-10-21` and `managed-agents-2026-04-01`?**

Two dated values show up in Anthropic's example request for archiving a Managed Agents session on Amazon Bedrock, a beta Claude API operation named Archive Session. The value `2026-10-21` is sent in a header typed as an optional string, `anthropic-version`. The value `managed-agents-2026-04-01` is sent in a header typed as an optional array of AnthropicBeta values, `anthropic-beta`. The request that carries them is `POST /anthropic/v1/sessions/{session_id}/archive`.